**Decision guide: extended thinking, interleaving or adaptive thinking on the Claude API**

Extended thinking sets a fixed reasoning budget with `budget_tokens` and the thinking type `"enabled"`. Because it is deprecated, the first question is whether you need it at all.

**Is adaptive thinking available to you?** If so, move the request to adaptive thinking and effort. Extended thinking is intended for earlier models, where adaptive thinking isn't an option.

**Does your model accept a budget?** The supported list is `claude-opus-4-6`, `claude-opus-4-5-20251101`, `claude-sonnet-4-6`, `claude-haiku-4-5-20251001` and `claude-mythos-preview`. The feature is stable on Microsoft Foundry, Claude Platform on AWS, Amazon Bedrock and its bedrock-runtime variant, both the Google managed and Anthropic managed versions of Claude Models on Google Cloud, and the Claude API itself. If the API answers with a 400 `invalid_request_error` saying `"thinking.type.enabled" is not supported for this model. Use "thinking.type.adaptive" and "output_config.effort" to control thinking behavior.`, the model lacks extended thinking. Migrate to adaptive thinking with `output_config.effort`.

**Do you need reasoning between tool calls?**

| Situation | Choice |
|---|---|
| Thinking once, at the start of the turn, is enough | Extended thinking with no beta |
| Thinking after tool results, on a model where interleaving works | Send the `interleaved-thinking-2025-05-14` beta |
| Thinking after tool results on Claude Opus 4.6 | Adaptive thinking, because this model ignores the beta |

Appearing on the supported list doesn't guarantee interleaving. Claude Opus 4.6 accepts `budget_tokens`, yet sending it the beta changes nothing.